# Decision guide: choosing spend cap values in Claude for Government

In Claude for Government, a spend cap restricts how much a single organization can spend from its billing account (the credit pool it is linked to) within a 5-hour or 7-day window. A tenant administrator chooses a value for each window.

**First, will a cap count the usage in question?** Caps apply to usage on self-managed seat tiers. The seat price covers usage on Anthropic-managed seat tiers, so that usage does not count toward a cap.

**Next, pick the values.**

| Goal | 5-hour cap | 7-day cap |
|---|---|---|
| Limit only the shorter window | Dollar amount | Blank |
| Limit only the longer window | Blank | Dollar amount |
| Limit both windows | Dollar amount | Dollar amount |
| Place no limit on either window | Blank | Blank |

A blank field means no limit on that window. When both fields hold amounts, the two caps operate simultaneously: whichever is reached first refuses the organization's usage until that window resets.

**To halt billed requests, use $0.** A cap of $0 refuses the organization's requests billed to the account, and it keeps refusing them until a tenant administrator raises or clears the cap. Do not type $0 to mean "unlimited."

**Then enter the decision.** On the **Billing** page, go to the billing account's **Spend caps** section, click the organization's row to expand the editor, type the dollar amounts, and click **Save caps**.